Connector settings in Claude Enterprise are freely reversible. A connector gives Claude access to another application, and three things about it can be changed later in organization settings: which connectors have been added, how each group is scoped, and whether access is read-only or read-write. Reversible does not mean free of impact, because revoking write access or removing a connector breaks the workflows that members built on it.